**I'm new to this topic and curious why a company like Zoom turned to generative AI at all. Did it have evidence that AI helps teams work faster?**

It had survey evidence that it commissioned itself. In a Morning Consult survey commissioned by Zoom, 84% of leaders whose teams use AI reported faster task completion and increased productivity. That result is self-reported, and it covers only leaders whose teams use AI. According to Anthropic's case study on Zoom, the company identified a need to streamline workflows so that users could focus on tasks requiring human creativity and strategic thinking, and it saw generative AI as a potential solution. Its assistant, Zoom AI Companion, uses Claude and other third-party models to automate routine tasks.